**Another process is changing Claude Code's temp files**

Claude Code keeps Bash command output in files under its temp directory. If a different process swaps, links, or deletes entries there during a session, the check on those files fails again and again, and you see `task output swap refused` repeatedly. The remedy is to give Claude Code a location that no other program manages and then start Claude Code again. The setting that chooses this location is the `CLAUDE_CODE_TMPDIR` environment variable.